**Getting a Claude artifact to someone else**

To let another person open your artifact, first make sure you're in Claude Desktop or Claude on the web, because the iOS and Android apps don't let you change sharing settings. With the artifact open, click "Share." Team and Enterprise users can add people from their organization there, and Enterprise users can add groups, setting each one's access level. Under that list sits a menu with a label such as "Only you"; use it to decide who else may open the artifact. Finish by copying the link and sending it.